A developer at a tutoring company has been guessing which single function a student's message needs, then offering Claude only that one. Messages such as "remind me about my exam in 30 days" break her approach, since they need the date, some arithmetic and a reminder.

She can offer Claude all the tools together. In the Claude Academy course "Claude with Amazon Bedrock", the Python `run_conversation` function passes every tool schema to its `chat` function in one array. A schema is the JSON description of a function's expected parameters and their types.

```python
tools=[
    get_current_datetime_schema,
    add_duration_to_datetime_schema,
    set_reminder_schema
]
```

With all three available, a single request can run a workflow of several tool calls. She also needs a branch for each tool name in the `run_tool` routing function, so each requested tool actually executes.